**Q: A customer told support, "All I did was hit Log out of all devices on claude.ai, and now your app wants me to log in again." That button only affects Claude itself, doesn't it?**

It can affect your app too. When a user clicks **Log out of all devices** on claude.ai, your app's Sign in with Claude token refresh can fail with `invalid_grant`. The customer's account of events is therefore a plausible explanation, even if they never unlinked your app.

Handle it like any other `invalid_grant` on refresh in the Sign in with Claude beta: treat the user as signed out and send them to sign in again with offline access, the approval that lets your app keep its access. If your app stores tokens on each device, let the user begin that sign-in, because it ends their tokens on other devices.